Three kinds of user want the same agent at a moving company: a dispatch app written in-house, a nightly script, and route planners who don't write code. The developer wonders whether each one needs a custom front end.

A self-hosted Claude Managed Agents server, meaning the Managed Agents service as you run it on your own infrastructure, already has a way in for each. Your applications are your own code and scripts, and they reach the server with the SDK or the `ant` CLI. The dispatch app can use the SDK, and the nightly script can call `ant`.

People have the console on your server. It is a webpage at the server's address, where they sign in through your identity provider to create agents and run sessions. The route planners open that address in a browser, sign in, and start a session themselves.